Budget planning at a library-upgrade service for Python shops hinges on one question: what is gained by escalating only the patches that fail their tests? Anthropic computed this for Claude Opus 5.5 on a SWE-bench Pro subset by varying effort, the setting for how much the model thinks, calls tools and self-verifies.

Everything at `high` solved 95.3% of tasks for $0.29 USD per task. Starting at `low`, where 13% failed, and re-running those at `high` solved about 97% for about $0.17 USD. Starting at `medium` also reached about 97%, for about $0.24 USD. Both figures include the failed cheap attempts.

The planner should book the saving, not the score. Most of the small lift is just a second attempt: re-running a `high` run's failures at `high` scores about the same for more money. The policy needs reliable tests, and failures take two runs' time.